**Q: I'm new to using @Claude in Slack. It gave me a total with no hedging at all, and a coworker later showed me the number was too low. I figured a confident tone meant it had checked everything. What happened?**

Claude Tag, the Claude that answers `@Claude` mentions in Slack, can be wrong even when it sounds certain, so a confident tone doesn't confirm the result. The most common wrong answer in Slack is an incomplete one: Claude queried one source or one date range and then reported what it found as if that were the whole picture. A total that came out too low fits that pattern. To find out what was covered, check the source links Claude posted and ask in the thread, "which channels did you search?"